`OTEL_METRICS_INCLUDE_RESOURCE_ATTRIBUTES` is a Claude Code environment variable that controls whether the keys you declare in `OTEL_RESOURCE_ATTRIBUTES` are included as attributes on OpenTelemetry metric datapoints and events. Its default is `true`, so those keys are included unless you change it. It is one of the variables Claude Code offers for managing cardinality, and the value `false` leaves the keys out.

```bash
export OTEL_METRICS_INCLUDE_RESOURCE_ATTRIBUTES=false
```